**Do cut-off answers get dropped from a Claude eval report, or averaged in as failures?**

Neither. An answer clipped by token or context limits surfaces as `status: truncated`. The row is counted and shown in the report, but it isn't averaged in as a wrong answer. The explicit status matters because truncation is easy to misread as the model choosing to stop.

You can also check ahead of time whether clipping will occur. Find the longest prompt in the case set and estimate the longest plausible correct answer, then compare them with the configured context window and `max_tokens`. The limits should leave room for every case, so that no correct answer is cut short by configuration.